AI taking on 80% or more of customer and employee requests, with AI-assisted people covering what remains, is a target Zendesk is working toward and not a reported result. As its next move after launching custom agents on Claude, the company intended to add more specialized agents made for particular industries and kinds of work. Zendesk calls the long-term goal an Autonomous Service Workforce.